Anil is writing a Claude Code plugin and wants a user-configured value to reach several parts of it. He pastes a `${user_config.*}` reference wherever the value is needed, and Claude Code reports plugin errors.

Three places produce such an error, each with its own message. A reference in a shell-form command, in a plugin monitor's command, or in an MCP server's `headersHelper` gives these lines, in that order:

```
references ${user_config.*} in a shell-form command
Monitor "<name>" from plugin <plugin> references ${user_config.*} in its command
headersHelper for MCP server '<name>' references ${user_config.*}
```

The wording tells Anil where to look. The monitor message names both the monitor and its plugin, and the `headersHelper` message names the MCP server. He searches the plugin for `user_config` and takes the reference out of those three places.